A platform engineer has inherited a Terraform configuration for a support agent and wants to see what the agent's memory store holds without leaving her infrastructure code. The Anthropic Terraform provider, installed from the source address `anthropics/anthropic`, has a data source for this: `anthropic_beta_bedrock_memories` lists the memories in a memory store.

She needs to supply one thing. `memory_store_id` is the only required argument, and it takes the ID of the store to list from, a string of the form `memstore_...`.

```hcl
data "anthropic_beta_bedrock_memories" "support" {
  memory_store_id = "memstore_..."
}
```

Every other argument is optional. She should also keep in mind that the provider is public beta, pre-release software, so breaking changes may require updates to her configuration as development continues.